Archiving and inventory account for six of the tools listed for the GoDaddy plugin in the Claude marketplace. Four names concern archiving a collection, a product or variants in a store: `archive_store_collection`, `archive_store_product`, `archive_store_variant` and `archive_store_variants`. The other two concern a store's inventory, and they are called `adjust_store_inventory` and `commit_store_inventory`.